**SWA is working on the Idira side. What has to exist on Claude Platform, and is it all click-through?**

An Idira Secure Workload Access (SWA) workload needs three resources for Workload Identity Federation: a federation issuer, a federation rule and a service account that the workload acts as.

A wizard in the Claude Console creates them. Open the Workload identity page at `platform.claude.com/keys/workload-identity`, click **Connect workload**, choose **New provider**, and then choose **Custom OIDC**. After creating the rule, the wizard displays a test snippet. Copy the IDs from it, because the SDK's environment variables need them.

Clicking is optional. The Admin API takes the same values that you would type into the wizard.